A museum audio-guide app answers visitor questions about one exhibition. Its developer glues the exhibition catalogue and the visitor's question into a single string and sends it as the user message, then finds no clean spot to say "reuse everything up to here."

Prompt caching on the Claude API handles this once the user message is split into two text blocks. The first block holds the context that all requests share and carries the `cache_control` marker, which sets the breakpoint where the cached prefix ends. The second holds the question.

```json
"messages": [{"role": "user", "content": [
  {"type": "text", "text": "<shared context>", "cache_control": {"type": "ephemeral"}},
  {"type": "text", "text": "<varying question>"}
]}]
```

Only the catalogue block is marked. The question block stays unmarked because it differs every time, so an entry that included it would be written by one request and read by none.